Attestations in claude.ai Security posture reach beyond manual controls, the kind that a person decides because Anthropic cannot read the setting. Most controls can carry one, and that includes automatic controls, whatever result their check produces. An attestation captures what a person states about the organization's standing on a control. It is not the output of a check. "Most" is the limit here, so not every control accepts an attestation.